A two-person startup built a web tool that joins video calls for sales teams. It works with meetings on the founders' own account, but the first outside customer's meeting rejects it with error `4011`.

In the Zoom Meeting SDK for Web, `4011` is NOT_ALLOW_CROSS_JOIN, which means a cross-account join was blocked. It sits among the connection errors, the 4000-4999 range. The error-code reference in the Zoom plugin, a Claude plugin for planning, building and debugging Zoom integrations kept in Anthropic's knowledge-work-plugins repository, gives one solution: "Publish app on Marketplace (see 6.1 ToS)."

Unlike `4009` SERVER_ERROR, whose listed fix is to retry the request, `4011` is resolved by publishing. The founders' next step is to read 6.1 of the ToS and publish their app on Marketplace.